The IT helpdesk bot at a university keeps picking the wrong action. It has two tools called `lookup` and `search`, both described as "Find information." The administrator who maintains it is drafting a paragraph for the system prompt that explains each tool again.

With tool use on the Claude API, the better fix is in the tool definitions. Their schemas are already rendered into every request, so a prose recap in the system prompt just adds tokens. Instead, the administrator should sharpen the tool names and write descriptions that do not overlap. `lookup` could become `get_ticket`, described as retrieving one support ticket by its number, and `search` could become `find_help_article`, described as finding knowledge-base articles by topic. Clearer names and non-overlapping descriptions typically resolve the confusion without costing any extra tokens.